A 400 from the Claude Messages API ending in `block_binding: Extra inputs are not permitted` is what a request gets today when it includes `thinking.block_binding` but lacks the matching beta header. It should not be read as a result of the preserved-thinking check, which compares thinking blocks against the history sent. The field needs this header beside it:

```http
anthropic-beta: thinking-binding-controls-2026-08-01
```